**Can a single Slack channel really get its model from one place, its instructions from another, and its on/off state from a third?**

Yes. The Claude Tag API (beta, Claude Enterprise only) names a source for each setting, and the sources can differ. This excerpt comes from a channel read with `include_inherited` set to `true`:

```json
{
  "settings": {
    "enabled": false,
    "instructions": "Be brief.",
    "model": "claude-opus-5-6"
  },
  "sources": {
    "enabled": {
      "type": "slack_workspace",
      "slack_workspace_id": "slws_011CZkZnWa7xPc3uJfZe5LgT"
    },
    "instructions": [{ "type": "slack_default" }],
    "model": {
      "type": "slack_channel",
      "slack_channel_id": "slch_011CZkZmRt4vNq8sHbYw2KdX"
    }
  }
}
```

Here the workspace turned Claude off. The instructions come from the Slack defaults, meaning the organization-wide values set in claude.ai. The channel itself chose `claude-opus-5-6` as its model.